If one Claude API response contains two tool requests, a Go program answers both in a single user message. It collects the results in one slice, appends that message to the history, and calls `client.Messages.New` again with `Messages` and `Tools`, both of which are passed on every iteration. A response that produces no results ends the cycle. This structure is the tool-calling loop of the Anthropic Go SDK, and each pass finishes as follows:

```go
if len(toolResults) == 0 {
	break
}
messages = append(messages, anthropic.NewUserMessage(toolResults...))
```